**Storing Claude's whole reply, not only its text (C# SDK, beta compaction)**

A beta Claude API response can contain thinking blocks and compaction blocks in addition to text. To preserve them for the following turn, a C# program wraps the JSON of each block in a request-side block and appends the full list to the conversation. The Anthropic C# SDK type for that history entry is `BetaAssistantMessageParam`, and the LINQ projection relies on `using System.Linq;`.

```csharp
BetaMessage resp = await client.Beta.Messages.Create(betaParams);

messages.Add(new BetaAssistantMessageParam
{
    Content = resp.Content.Select(b => new BetaContentBlockParam(b.Json)).ToList(),
});
```